Kenji, a front-end freelancer, likes working with Claude Code in his editor. He asks for a tweak to an animation, looks at the result, and asks for the next one. Lately he has noticed that he gets nothing else done during those hours, and he wonders whether he is using the tool wrong.

He isn't. A local Claude Code session in a terminal or editor is typically synchronous: make a request, wait for Claude to respond, review the changes, then make another request. That loop gives fine-grained control, and the price is his attention throughout. A cloud session, which runs on cloud infrastructure with his GitHub code, works differently: he assigns a larger task, Claude works independently, and he reviews later. Kenji can keep the editor loop where he wants tight control and send bigger jobs to the cloud.